**Questions and answers about the Claude Academy course "AI Capabilities and Limitations"**

*How many lessons does the course have?*
There are 13. A Course Quiz follows the lessons, and a completion badge is the last item in the course outline.

*Which lessons come first?*
The course begins with a section named "Getting started". Its three lessons are "Intro to AI Capabilities and Limitations", then "What We Mean by AI", then "How AI Gets Its Character".

*I have only five minutes. Is there a lesson that fits?*
"Try It Out: Knowledge" is listed at 5 minutes. It is lesson 7 of the 13, and it sits directly after the lesson "Knowledge" and directly before the lesson "Working Memory".

*Where is "When Properties Collide"?*
That lesson belongs to the final section, "Putting it all together and next steps". The lesson "Next Steps" follows it in the same section.

*Is "Next Steps" a section or a lesson?*
"Next Steps" is a lesson. The similar wording comes from the title of the section that contains it, "Putting it all together and next steps".

*Does the Course Quiz count as one of the 13 lessons?*
No. The quiz comes after the 13 lessons. A learner who finishes "When Properties Collide" and "Next Steps" has reached the end of the lessons, and the Course Quiz and the completion badge are what remain.